**Why signing in doesn't fix it**

Rosa uses a personal claude.ai subscription at home. At her new job with an insurance-software team, Claude Code is billed through the employer's AWS account. When requests fail on her first morning, she tries `/logout` and `/login`, expecting the subscription sign-in she knows to solve the problem.

Her work setup uses Claude Platform on AWS, the Anthropic-operated Claude API with AWS authentication. For this provider, the `/login` and `/logout` commands don't sign anyone into a claude.ai subscription. Authentication runs through AWS credentials or a workspace API key.

Rosa should look there. If her team signs requests with AWS credentials (SigV4), she logs in with the AWS CLI, for example `aws sso login --profile my-profile`, before starting Claude Code. If the team uses a workspace API key from the AWS Console, she checks that `ANTHROPIC_AWS_API_KEY` is set.